Admin, Owner, and Primary Owner are the Anthropic roles able to link a cloud account in the Verification Portal. Admin applies in the Claude Console, while Owner and Primary Owner apply on a Claude Team or Claude Enterprise plan. If other organizations are linked to yours in the portal, the role is required in each of them as well, so having it in a single organization falls short.